# Questions and answers about Delegation in Claude Academy's AI Fluency course

**Where does Delegation sit in the course?**
In AI Fluency Framework Foundations, Delegation is the first core competency of AI Fluency. The lesson "A closer look at Delegation" presents it as thoughtful decision-making about which work you do yourself, which you do in collaboration with AI, which AI handles independently, and how the tasks are distributed.

**What is it made of?**
It has three key components, named Problem Awareness, Platform Awareness and Task Delegation. In order, they deal with your goals and the work involved, with what different AI systems can do, and with dividing the work between you and AI.

**Does good Delegation mean automating as much as possible?**
No. The goal isn't to automate everything. For any given task or goal, you are trying to build the most effective partnership between human and AI.

**Is knowing about AI enough to delegate well?**
An understanding of AI capabilities is one of two requirements. The other is domain expertise, meaning expertise in your own field. Effective Delegation depends on both, and it is essential for working with AI systems effectively and efficiently.

**How do learners apply it on a larger scale?**
The lesson that follows "A closer look at Delegation" introduces a multi-step project. You select one that interests you, define your vision for it, break it down into tasks and create a delegation plan that strategically divides the work between you and AI. You keep working on the same project for the remainder of the course, applying all the AI Fluency competencies to it as you progress.